**Use cases and Company steps of the developer portal**

Use cases and Company are steps four and five of the Claude Connectors Directory developer portal. Use cases asks for the connector's primary use cases, what users need before they can connect (such as accounts, plans, or other setup), and whether the connector reads data, writes data, or both. Company asks for the company name, its website, and a primary contact for review updates.